A feature request was approved an hour ago, yet no preview site has appeared. Sana, the release engineer, needs to work out which automated stage to inspect.

Her team is experimenting with the Long-Horizon Coding Agent Demo, Anthropic's archived and unmaintained AWS re:Invent 2025 repository. Its GitHub Actions workflows live in `.github/workflows/` and include three that cover separate stages. `issue-poller.yml` polls for approved issues, and the poller runs every 5 minutes. `agent-builder.yml` invokes AWS Bedrock AgentCore, where the Claude agent is started. `deploy-preview.yml` deploys the built app to CloudFront.

Sana can check them in that order. She looks at the poller if the approved issue was never detected, at the builder if the agent never started, and at the preview workflow if the work finished but nothing reached CloudFront.